**`betas=["context-management-2025-06-27"]` in a Python call**

This argument enables the Claude API's context editing beta in the Claude Python SDK. It is passed to `client.beta.messages.create`, and the SDK sends it as the `anthropic-beta` header. The reply is available in `response.content`.

```python
client = Anthropic()

response = client.beta.messages.create(
    model="claude-opus-5-6",
    max_tokens=1024,
    messages=[{"role": "user", "content": "Hello, Claude"}],
    betas=["context-management-2025-06-27"],
)

print(response.content)
```

As a beta, context editing is experimental and may have breaking changes with notice.